Yusuf submitted his data-cleaning plugin yesterday and has to tell his manager what could happen next. He expects a simple yes or no.

A finished scan by Anthropic's directory has three possible outcomes for a plugin version, which he can follow in the developer portal at claude.ai/directory/manage:

* **Passes every check:** the version can be published. It isn't live until it is published.
* **Held for a reviewer:** an Anthropic reviewer reads the version, and it can go live only after the reviewer clears it. The plugin pre-submission checklist lists the findings that hold a version.
* **Doesn't pass:** the portal lists the rules that the version breaks.

To see where his version landed, Yusuf opens the plugin from **Submissions** and looks at the **Versions** tab, which lists each scanned commit with the result of its checks.